**A free-text box on a trip finder**

A booking site replaces its date pickers and filters with one text box. A traveler types "a quiet beach hotel in June, near an airport," Claude interprets the request, and the page shows hotels or flights from the site's own inventory. The developer worries that accepting free text automatically puts the feature in the more open category.

Claude Platform classifies offerings as promptable or non-promptable, and typing in one's own words doesn't decide the matter alone. An offering can be non-promptable when its output is limited. Travel search is a typical example: end customers describe a trip in their own words and get back hotels or flights from the developer's inventory. Provided the trip finder returns only those inventory results, the developer can classify it as non-promptable, with limited output as the reason.